Functional code, proper error handling, and modern syntax and patterns compatible with the latest SDK version: these are the qualities required of the code examples Claude produces for a new Claude Agent SDK project, whether it is written in TypeScript or Python. The requirements are listed among the important notes of `/new-sdk-app`, the project-creation command in the Agent SDK Development Plugin (`agent-sdk-dev`) of the anthropics/claude-plugins-official repository.